**Q: Zoom OAuth: nightly server job vs. multi-tenant SaaS app. Which guides in the Claude Zoom plugin?**

The `zoom-general` skill of the partner-built Zoom plugin (repository anthropics/knowledge-work-plugins) indexes three OAuth pattern guides. For the nightly job, read "Backend Automation (S2S OAuth)", where S2S means server-to-server; it covers running server-side jobs with account-level OAuth credentials. If that backend also reacts to events, "Server-to-Server OAuth with Webhooks" combines account OAuth with event-driven backend processing. For the SaaS product, "SaaS App OAuth Integration" implements user-level OAuth in multi-tenant SaaS apps.

A separate guide, "Token and Scope Troubleshooting" (`use-cases/token-and-scope-troubleshooting.md`), is for debugging OAuth scope and token mismatch issues.